`replacesBuiltinTools` is an object on a remote entry of `managedMcpServers`, the managed-configuration key that lists MCP servers for Claude Desktop on 3P. It makes Claude's web fetch get every page through a tool of that server. Set it on one server only, or web fetch turns off. The server decides what it reaches: neither `allowedEgressHosts` nor the sandbox limits it. In this example, `fetch_page` stands for the name of the server's own tool.

```json
"replacesBuiltinTools": {
  "WebFetch": "fetch_page"
}
```